"No answer" is a label that the grader of a Claude API eval reserves for output that is empty, crashed, truncated or unparseable. It must differ from the label for a negative the model actually asserted, such as "no vulnerabilities found". The distinction matters in detection, classification and retrieval evals, where "none" is a valid answer. When the two share a label, a runner that errors on every input scores identically to one that carefully found nothing.